**27 browser tools by default, four more on request**

Claude gets 27 browser member tools out of the box, from a total of 31. The remaining four stay hidden until switched on, namely `read_console`, `read_network`, `javascript_exec` and `file_upload`. The last two warrant particular restraint: for security, leave them off when the task can do without them. This whole set comes from one entry of type `browser_toolset_20260801` in a Messages API request's `tools` array, which turns on the browser use tool.